# Meeting identity in Zoom breakout rooms

The Zoom plugin is a partner-built Claude plugin kept in the anthropics/knowledge-work-plugins repository on GitHub. Its zoom-apps-sdk skill includes an example guide on breakout room integration, which covers three tasks: detecting breakout rooms, tracking room changes and syncing state across rooms.

All three tasks follow from how a meeting is identified once it splits up. According to the guide, every room in a meeting that uses breakout rooms receives its own meeting UUID. A Zoom App therefore needs to handle the transitions between rooms. Syncing state between rooms is optional.

The Zoom Apps SDK exposes two identifiers for this purpose:

| Property | What it identifies | Behavior |
|---|---|---|
| `meetingUUID` | The current room | Unique per room, and changes when a user moves to a breakout room |
| `parentUUID` | The original meeting | Set in breakout rooms, null in the main room |

Because `parentUUID` holds the UUID of the original meeting, it links all breakout rooms back to the main meeting. The value is null for a user in the main room, so the plugin's examples use a fallback:

```javascript
const { meetingUUID } = await zoomSdk.getMeetingUUID();
const context = await zoomSdk.getMeetingContext();
const parentUUID = context.parentUUID || meetingUUID;
```

Here `zoomSdk` is the SDK object, and `context` is the result of `zoomSdk.getMeetingContext()`. In a breakout room the expression picks `context.parentUUID`. In the main room it picks `meetingUUID`.